**Who deletes expired data from my EFS S3 bucket, and when?**

*I'm curious how cleanup works. Which role removes objects, and could one vanish while part of it is still within retention?*

On Claude Platform, with customer-owned Amazon S3 storage for Enterprise Frontier Safeguards (EFS, in beta), Anthropic deletes objects under the `slab/` and `media/` prefixes through the maintenance role, one of the bucket's IAM roles. For `slab/`, Anthropic waits until everything inside an object is past its retention period, so an object that still holds in-retention data isn't deleted.

Some buckets use a `safeguards-data/` prefix. If yours does, the same rules on deletion and on protecting object versions apply to the matching prefixes beneath it, such as `safeguards-data/slab/` and `safeguards-data/media/`.